**Marking the email that actually goes to outside counsel**

`Privileged & Confidential — Attorney-Client Communication / Attorney Work Product` is the typical house marking for a status email sent to outside counsel on a retained matter, which is treated as a privileged communication in its own right. The exact wording comes from the privilege conventions in the plugin's `CLAUDE.md`. The sent message should not reuse the work-product header found on the markdown draft, because that header covers the internal record alone. A note making this distinction is built into every draft from oc-status, a skill in the litigation-legal plugin of Anthropic's claude-for-legal repository.